A model call from a self-hosted Claude Managed Agents server carries the conversation so far. That includes the prompts, the inputs given to tools, and the results that tools returned. The recipient is the server's inference provider, the service that answers model calls, which is the Claude API by default and can be configured to be another provider.